A UX designer wants to look at the screens of a sample shopping app, but she has no API credentials and wonders whether she has to request them first. For the ACME retail example in Anthropic's anthropics/commerce-agents repository, it depends on what she plans to do.

Browsing the catalog works without a key, and so do the widgets in the merchant portal, the app for store staff. She can start the demo and review those parts right away.

Chat is the part that needs credentials. Before she can talk to the agents, `ANTHROPIC_API_KEY` has to be set in one of two places: the `.env` file at the root of the repository, or the environment. If she later wants to review the conversational flow, that variable is what she needs to supply.